An office administrator uploads a staff handbook to an AI model and asks about leave policy. A colleague asks whether the answer came from what the model "already knew" or from the file, and she realizes she has been treating those as one thing.

Claude Academy's AI Capabilities and Limitations course separates them. Knowledge is what the model absorbed during training, frozen at its knowledge cutoff. Working Memory is what the model is paying attention to right now: your prompt, your documents and your conversation. The course covers four properties and says Working Memory has the hardest edge of all four.

Her uploaded handbook and her question sit in Working Memory. General facts about how leave policies usually work come from Knowledge. For rules specific to her office, she should supply the handbook rather than assume training covered them.